To explain activity in its AWS logs, a sports-ticketing company wants each Anthropic session on its bucket tagged with a purpose. Its developer, who runs a Claude-based fan-support agent, considers guessing the purpose from object names.

No guessing is needed for the review role, `anthropic-efs-${RoleDigest}-review`, in the Enterprise Frontier Safeguards (EFS) CloudFormation template for a customer-held Amazon S3 bucket. Anthropic states each session's job in its source identity, and CloudTrail records that value. Three values are accepted:

```yaml
sts:SourceIdentity: [anthropic-efs-review-cases, anthropic-efs-review-responses, anthropic-efs-review-removal]
```

The trust policy also limits the caller. It must be a role in AWS account `804820989669` within Anthropic's AWS organization, its name must match `anthropic-review-broker-*`, and it must have no path (`role/*/*` ARNs are excluded). The developer can group CloudTrail events by source identity to see the job behind each session.